**Where `org-plugins/` plugins work: the Claude tab**

Plugins placed in `org-plugins/`, the system-wide organization plugins directory of Claude Desktop on 3P, are available in the Claude tab. Their reach has a limit: Code sessions don't load the skills, commands, sub-agents, or hooks of these plugins. A plugin that must reach Code sessions should therefore be distributed through a plugin marketplace and not copied into `org-plugins/`.